**Where `system` falls in the Claude prompt cache hash**

`system`, the top-level field that holds operator instructions in a Claude Messages API request, is the second input to the prompt cache hash. The cache hashes the request prefix in a fixed sequence: `tools` first, `system` next, `messages` last. Every conversation turn therefore comes after the system prompt. Any edit to `system`, however small, gives the prefix a new hash, and the request misses the cache for the system prompt and for all cached messages that follow it. Appending a single sentence is enough to cause that miss.